**Forcing a secret store in the MCP Inspector**

Normally the MCP Inspector probes the OS keychain to decide where credentials are kept. To bypass that probe and choose the store yourself, set `MCP_INSPECTOR_SECRET_STORE` to one of three values, in any letter case: `keyring`, `file` or `memory`. The setting applies to the web, CLI and TUI clients and to the experimental `mcpdo` connection client. An unrecognized value triggers a warning and has no effect, while an empty string is handled as if the variable were absent.